A video-game studio writes a story assistant that plans plot threads over long sessions and reuses Claude's earlier reasoning. Its infrastructure team will host it through Amazon, Google, or Microsoft, and the writers don't want that decision to shrink their choice of model.

Each vendor has an option with the whole set: Amazon Bedrock (bedrock-runtime), Claude Models on Google Cloud (Google managed), and Microsoft Foundry (hosted on Anthropic). On these three, preserved thinking, which determines the earlier-turn thinking blocks a model can use, is available through the Messages API for all nine supported models. They are Claude Fable 5.2, Claude Mythos 5.2, Claude Fable 5.1, Claude Mythos 5.1, Claude Opus 5.6, Claude Opus 5.5, Claude Sonnet 5.6, Claude Sonnet 5.5, and Claude Haiku 5.5.

The parenthetical names matter. Amazon Bedrock without bedrock-runtime and Microsoft Foundry (hosted on Azure) each list only four models.